**Where the key comes from**

"My key works for our transcript summaries, so why not here?" asks a developer at a podcast network. He made that key himself in the Claude Console, and now he wants to use it to manage Claude in the company's Slack.

A key created in the Claude Console doesn't work with the Claude Tag API, the beta API (Claude Enterprise organizations only) that manages Claude Tag in Slack. It takes an Enterprise Admin API key, which is created in claude.ai by the organization's primary owner.

He should ask the primary owner to do the following:

1. In claude.ai, open **Organization settings > API**, the API settings page at https://claude.ai/admin-settings/api-access.
2. Create a key with `read:claude_tag` (for `GET` endpoints), `write:claude_tag` (for `POST` and `DELETE` endpoints), or both.

The key is then sent in the `x-api-key` header.